At an engineering consultancy, an employee types "What's the status of the pump station job?" into the internal support agent. The screen says "thinking..." and stays that way until the answer appears. The team lead, Marcus, wants employees to see that the agent understood the question and is acting on it.

Streaming with the Messages API fits this need. A streamed response reaches the application piece by piece, before it is finished, whereas a non-streamed response arrives only when complete. A streamed tool call delivers the tool's name first, so the screen can switch to a specific message such as "Looking up project..." as soon as Claude picks the tool.

In the Python SDK, Marcus's developer sends the request with `client.messages.stream(...)` and updates the waiting message when the tool call's opening event arrives.